A biotech company's reviewer portal shows who started each claude.ai chat, when, and with which model, yet the pane meant for the conversation stays empty. The developer calls one endpoint and expected the text to be in it.

The Compliance API (Claude Enterprise organizations only, scope `read:compliance_user_data`) splits this into two calls. List chats, `GET https://api.anthropic.com/v1/compliance/apps/chats`, returns metadata only: fields such as `id`, `name`, `created_at`, `updated_at`, `deleted_at`, `href`, `model`, `organization_uuid`, `project_id`, `user` and `tags`. Message content, attached files and inline artifacts (structured documents Claude generates inside a chat) come from Get chat messages, called for each chat ID:

```bash
curl --fail-with-body -sS \
  "https://api.anthropic.com/v1/compliance/apps/chats/claude_chat_01H5CWunD7RpVJ5bHa8RCkja/messages" \
  -H "x-api-key: $ANTHROPIC_COMPLIANCE_ACCESS_KEY" \
  -H "anthropic-version: 2026-10-21"
```

The portal can fill its table from the list and request the messages when a reviewer opens a row.